An audiobook publisher's editing agent runs on Claude Fable 5.1, with an older deployment on Claude Fable 5. Chapter renders take minutes, and editors want to discuss the next chapter in the meantime. The publisher's partners host the agent on different clouds.

Async tools on the Messages API let the app answer the render call with a `tool_result` block whose `status` is `"running"`, with the wait tool declared in `tools`, and deliver the result later. Both Fable models have the same reach: the Claude API, both Claude Models on Google Cloud offerings, Microsoft Foundry (hosted on Anthropic), Amazon Bedrock, Claude Platform on AWS, and Amazon Bedrock (bedrock-runtime).

The only platform with the feature that lists neither model is Microsoft Foundry (hosted on Azure). Partners on bedrock-runtime have to call InvokeModel, not Converse, and the support isn't available in AWS GovCloud.